Reading a Zoom webhook event name reveals both what was affected and what occurred. In `user.created` the subject is a user and the action is its creation; in `webinar.ended` a webinar has finished. The names `meeting.started` and `recording.completed` split at the dot the same way. Throughout the webhooks reference of the partner-built Zoom plugin for Claude (repository anthropics/knowledge-work-plugins), event names take this shape, `resource.action`.